Priya builds the website for a regional furniture retailer. Her manager wants support staff to be able to look at the same page a shopper is stuck on, live, and help them through it. She uses Claude with the Zoom plugin and wants to know whether it has any material on this.

It does. The Zoom plugin, found at `partner-built/zoom-plugin` in the GitHub repository anthropics/knowledge-work-plugins, is a Claude plugin for planning, building and debugging Zoom integrations. Among its files is a use-case guide titled "Customer Support Co-Browsing", at this path inside the plugin:

```
skills/general/use-cases/customer-support-cobrowsing.md
```

The guide covers enabling real-time collaborative browsing between support agents and customers. It names two purposes: resolving issues efficiently and assisting customers with completing forms. Its implementation steps begin with an authentication server and then integrate the customer's support page.